Since We Last Met is the third numbered section of the review prep doc produced by `/pre-meeting`, a skill in Anthropic's Claude for Financial Advisors plugin. It lists notable correspondence and the open action items from the last meeting, each with an assignee and a status. The skill instructs Claude to write the status as "unknown — pending CRM" unless the CRM's own task list confirms the item is done. Claude is told never to infer "done" from meeting notes that don't report completion.